Suppose a weather tool streamed through the beta tool runner in `@anthropic-ai/sdk` (TypeScript, Claude API) receives a number where its schema demands a `location` string. If the tool was defined with `betaZodTool`, its `run()` function is skipped, because the runner validates against the Zod schema first. If the text is not parseable JSON, the `for await` loop throws instead and needs a `try`/`catch`. Parsing happens when the tool's content block closes, under the setting called eager input streaming, `eager_input_streaming: true`. Tools written with `betaTool()` and JSON Schema are not validated at runtime.